**`IZoomVideoSDKDelegate` overrides for the command channel**

`IZoomVideoSDKDelegate` is the base class through which a Zoom Video SDK for Windows application receives command channel events. A derived class overrides `onCommandReceived` for incoming commands and `onCommandChannelConnectResult` for the channel's connection result. The Zoom plugin's example, in Anthropic's knowledge-work-plugins repository, forwards both to its `CommandHandler` helper class, which stores the connection result as its connected flag.

```cpp
void onCommandReceived(IZoomVideoSDKUser* sender, const zchar_t* strCmd) override {
    m_cmdHandler->OnCommandReceived(sender, strCmd);
}

void onCommandChannelConnectResult(bool isSuccess) override {
    m_cmdHandler->OnConnectResult(isSuccess);
}
```